**Known-good region for `us.` and `au.` model IDs?**

*Need one valid AWS region for each. Claude, Bedrock.*

For Claude on Amazon Bedrock's `bedrock-runtime` endpoint, these pairings are valid:

| Model ID prefix | AWS region it covers |
|---|---|
| `us.` | `us-west-2` |
| `au.` | `ap-southeast-2` |

Both prefixes select regional endpoints (CRIS), which route traffic through a named geography; `au` stands for Australia. Each region above is one example of what its prefix covers. Notice that the Australian region's name starts with `ap-`, so the region can't be guessed from the prefix letters. Before using either pairing, confirm that your model takes the prefix at all, and put it in place of `global.` in the model ID.